The package manager host list in Claude Managed Agents (beta) is the set of public hosts that a `limited` cloud sandbox reaches once `allow_package_managers` is `true`, on top of its `allowed_hosts`. It spans ten ecosystems: code hosting, Node.js, Python, Rust, Go, Java, Ruby, PHP, Ubuntu (apt) and containers. Anthropic maintains the list and may change it. When the agent handles untrusted input, a successful prompt injection could copy files out through one of these hosts. The Python SDK `networking` value looks like this:

```python
{"type": "limited", "allow_package_managers": True}
```